**Q: Years ago a colleague told me Opus and Sonnet react differently when a user leaves out something a tool needs. Which one guesses and which one asks? Is that still the rule?**

Your colleague was describing a real distinction from that period. According to a reference answer in the Claude Cookbook guide "Retrieval augmented generation", published July 2, 2024, when information needed for a tool call was missing, Opus was more likely to ask for clarification. Sonnet was more likely to infer or assume the missing parameters.

Two limits apply. These were tendencies ("more likely"), not guarantees for every request. The comparison also described the Opus and Sonnet models of July 2024, so it isn't a statement about how later versions handle missing tool parameters.